Before approving a new tool for his government contracting team, operations director Malik wants an inventory of its parts. His analysts, pricers and writers each ask whether anything in it serves their own job.

The GovTribe plugin for Claude, which uses the GovTribe MCP server, includes five skills, each aimed at one kind of work. The skill govtribe-capture-workflows assesses opportunities and pursuit decisions. The skill govtribe-deep-dive examines one record, agency, vendor, program or jurisdiction. Market sizing and forecasts belong to govtribe-market-intelligence, while labor rates and pricing models belong to govtribe-pricing-data. The fifth, govtribe-proposal-workflows, turns solicitations and amendments into materials such as compliance checklists and draft responses.

Malik can therefore point his analysts to govtribe-deep-dive and govtribe-market-intelligence, his pricers to govtribe-pricing-data and his writers to govtribe-proposal-workflows. The skill govtribe-capture-workflows fits whoever decides which contracts to chase.